Qt5 libraries are a required dependency of the Zoom Video SDK for Linux, according to the architecture guide in the partner-built Zoom plugin. They come bundled inside the SDK package. Setting them up takes two steps: copy the libraries from the SDK directory `samples/qt_libs/Qt/lib/`, then create symlinks for the versioned libraries.